Saving shared-screen frames to a file, applying effects to them and sending them to an encoder are the sample uses named in the Zoom plugin's raw-data screen-share example for the Zoom Video SDK. The app writes such logic in a callback of type `std::function<void(YUVRawDataI420*)>`, supplied as a lambda in the example:

```cpp
auto* delegate = new ShareRawDataDelegate([](YUVRawDataI420* frame) {
    ProcessShareFrame(frame);
});
```

The class that takes this callback at construction and passes each incoming frame along to it is `ShareRawDataDelegate`.